After a Java program creates an environment for Claude Managed Agents (beta), printing its identifier shows a value whose first characters are `env_`, the prefix that environment IDs carry. The value is read from the return value of `client.beta().environments().create(...)` in the Anthropic Java SDK.

```java
// environment = result of client.beta().environments().create(...)
System.out.println("Environment ID: " + environment.id());
```

The accessor on the returned object that exposes the ID is `id()`, written `environment.id()`.